**Using a Google account to sign in to the Claude Console**

If you would like your Google email address and password to get you into your Claude Console account, there are three steps. First choose the Google option on the Console's login screen, then type your Google credentials into the modal that appears, and finally click "Next." Authentication into the Console account follows that last click. The button that starts this flow is labeled "Continue with Google."